**Q: If Claude lets me add a server as a custom connector, Anthropic has vetted it, right? And it's read-only anyway?**

Neither assumption holds. Custom connectors let you connect Claude to arbitrary services that Anthropic has not verified, so being able to add a remote MCP server says nothing about whether it's safe. The access isn't necessarily read-only either. Connecting Claude to an external service grants it the ability to access and potentially modify data in that service, based on your permissions. Connect only to remote MCP servers you trust, and stay aware of how Claude interacts with web connectors. This applies on every plan that offers custom connectors: Free (limited to one), Pro, Max, Ultra, Team, and Enterprise.